Marta runs a small events company and has just started working with Claude in her team's workspace. She has three things to ask this morning and keeps hesitating over where to type each one.

Claude Tag puts Claude in the workspace like any teammate, so Marta can use the judgment she already applies to people. The starting question is who the work is for. Her notes for her own one-on-one are something she would send to a colleague by direct message, so she DMs Claude. The venue shortlist concerns only the three people planning the spring gala, so it goes in their private channel. The supplier checklist could help anyone on the team, so she asks in the public channel where supplier work happens. When a request would fit more than one of these places, the public channel is the one to choose.